Creating a Console Admin API key involves two settings, a name and a key expiration, and no scope selection. Sign in to the Claude Console with the admin role, open the Admin keys page at `platform.claude.com/keys/admin-keys`, click **Create admin key**, name the key, select the expiration and click **Add**. The new key manages the Claude Console organization it was created in. If the Safety Cases API is available to the organization at that time, the key can also read and respond to its Safety Cases, and that access can't be left out.